Before routing live users to a freshly configured workspace, the developer of a home-brewing advice app wants evidence that data is really reaching the team's Amazon S3 bucket. The workspace just switched to customer-owned storage, which under Enterprise Frontier Safeguards (EFS, in beta) keeps its Sealed Safety Data in that bucket.

The evidence is in the bucket itself. Send test requests with no sensitive data until new objects arrive under `slab/` or `safeguards-data/slab/`. Then wait 10 more minutes, because Anthropic's servers don't all pick up the change at once. Until that wait ends, send only test requests, since Sealed Safety Data might go to Anthropic-managed storage.

The check has a blind spot. If another workspace already sends data to the same bucket, new objects don't show that this change took effect. In that case, ask the Anthropic account team before sending real traffic.